Seeing how a market size estimate shifts under a different growth rate, market penetration or competitive capture assumption calls for calculations that are interactive. A user who already has a market sizing Excel workbook from Claude can ask, in a follow-up prompt, for those assumptions to become adjustable so that different scenarios can be compared. The result is a sensitivity model, built by Claude Cowork from the workbook.